**Does Anthropic store a tunnel's connector token?**

Anthropic does not store a tunnel's connector token, the credential that a tunnel is run with. When a developer asks the Claude API for the token, the value is retrieved live for that particular request. The call that performs this retrieval is the Tunnels API's Reveal Tunnel Token endpoint, `POST /v1/tunnels/{tunnel_id}/reveal_token`. It is in research preview, needs `anthropic-beta: mcp-tunnels-2026-06-22`, and can change with no deprecation period.